Listing skills and listing one skill's versions need different IAM actions on Claude Platform on AWS. `GET /v1/skills` is checked against `ListSkills`, whereas `GET /v1/skills/{id}/versions` falls under `GetSkill`, as do `GET /v1/skills/{id}`, the single-version read at `/v1/skills/{id}/versions/{version}` and the download at `/v1/skills/{id}/versions/{version}/content`. Adding a skill with `POST /v1/skills` needs `CreateSkill`, and removing it with `DELETE /v1/skills/{id}` needs `DeleteSkill`. All of these names belong to the `aws-external-anthropic` namespace.